**Rename a tab in Claude Docs by keyboard?**

Press F2 on the doc tab, which is one of the tabs inside a doc. This applies in the list of doc tabs shown beside the text, and only in a doc you can edit. To get there, press Tab from the doc's toolbar, then move between rows with the Down and Up arrows until you're on the doc tab you want.

In the same list, Shift+F10 opens a doc tab's menu. On a Mac laptop, press Fn+Shift+F10.